**I went looking for Claude for Excel activity in our Enterprise audit logs and found nothing. Are add-in sessions recorded anywhere we can get at?**

Finding nothing there is expected: activity in the Claude for Microsoft 365 add-ins (Excel, PowerPoint, Word, and Outlook) is left out of both Enterprise audit logs and data exports. The Compliance API is a separate feature from audit logs, and it does cover the add-ins. If your Enterprise organization has the Compliance API enabled, add-in sessions are included in it. No additional setup is required for this coverage, and the same Compliance Access Keys apply.